Technicians at an elevator maintenance firm ask an assistant about the same wiring diagram dozens of times a day. The backend keeps a home-made cache of the diagram's base64 string and pastes it into every Claude API request.

The Files API replaces that workaround. It is the image source meant for pictures that will be used repeatedly, or for cases where the developer wants to avoid encoding overhead. The diagram is uploaded once, the upload returns a `file_id`, and later messages point to that ID instead of resending base64 data:

```python
{"type": "image", "source": {"type": "file", "file_id": diagram_file_id}}
```

The backend stores `diagram_file_id` and drops its cache of encoded bytes. One platform exception applies. On Amazon Bedrock and Claude Models on Google Cloud (Google managed), only base64 sources are available, so a `file_id` cannot serve as an image source there.